**Why would a first eval for a Claude app have an upper limit on inputs as well as a lower one?**

Each end of the fifteen-to-a-hundred range guards against a different failure. With fewer than fifteen inputs, a single flaky case (one whose result varies between runs) swings the score. Well past a hundred, the app's owner won't review every case, which defeats the sign-off that makes them trust the result. Starting inside the range doesn't lock you in, because the set can be grown afterward. There is one exception to sizing by reviewability alone: if you already know that you will hill-climb, meaning iterate on the app to raise the score, also size the set against the change you hope to detect.